`claude mcp add --web` is a Claude Code terminal command that adds a remote MCP server as a claude.ai connector. It arrived in Claude Code 2.1.335 (December 3, 2026) for paid plans.

```
claude mcp add --web
```

That version also altered two slash commands in the terminal. Run with no server name, `/mcp enable` and `/mcp disable` were changed to open the MCP screen. To change every server at once, the argument `all` has to be typed:

```
/mcp enable all
/mcp disable all
```